Organizations that want to build AI software, deploy it and operationalize it securely, while keeping enterprise-wide visibility and control, are the audience for one of the products on the Claude Marketplace on claude.com. That product is Tines 3B. The marketplace labels it an "Enterprise AI platform" and marks it as "Powered by Claude."